A founder sketching an AI tool for research analysts plans to ship the answers first and add "where did this come from" links in a later release. The Kepler team, which built Kepler Finance with Claude, advises against that order. Their best practice "Build for provenance from day one," shared in Anthropic's April 30, 2026 article, concerns provenance, the ability to trace an answer back to its origin. The team's reasoning is that professionals are trained to verify everything, and so "Provenance has to shape the entire system, not get added at the end." In Kepler Finance this shows up when results land in a desk's Excel template, where one click traces each number to its exact line item, highlighted in the source document.